**The public anthropic-sdk-python repo has a branch called `next`. That sounds like where upcoming work goes, so I should open my PR there, right?**

No, leave `next` alone. In the public repository it is a release branch, and only automation writes to it. Release-please, the tool behind the release PRs, runs on `next` and merges it into `main` at a release. The repository's CLAUDE.md tells contributors not to open a PR against `next`, and not to merge or push to it by hand. Ordinary pull requests go to the default branch, which in the public repository is `main`.